**Q: I have the Admin role in our Claude organization, so I should be able to turn on Claude Tag for our Slack channels. Then each person configures it for themselves?**

Both parts need correcting. The Admin role can't set up Claude Tag's access and channels; only a Primary Owner or Owner can. Once the Claude app is installed, that person does three things:

1. Provisions Claude's identity.
2. Connects the organization's tools and repositories.
3. Chooses which channels Claude Tag can work in.

As for your teammates, they have nothing to set up individually once a channel is ready. Ask a Primary Owner or Owner to handle the setup. Claude Tag, which lets people tag @Claude in Slack to hand it work, is in beta on Team and Enterprise plans.